Analysis scripts for a transit agency live in AWS CodeCommit, and Marisol, the data analyst who owns them, cloned the repository over SSH years ago. Her agency uses Claude for Government, where she has Claude commit script updates in Claude Desktop tasks. An administrator has told her that the setup needs attention before January 4, 2027.

The reason is an upcoming security change: Git over SSH to AWS CodeCommit will stop working when Claude runs it in chats and tasks. The same is true on Claude Desktop on third-party (3P).

Marisol first sets up HTTPS credentials for AWS CodeCommit. She then changes her clone's remote, the address Git uses to reach the repository, to the repository's `https://` URL. The change is made per clone, so any other copy she works with needs its remote switched as well.